# Briefing: reading a full policy-diff report

This briefing is for lawyers who receive output from `policy-diff`, the skill in the regulatory-legal plugin of Anthropic's claude-for-legal repository that compares a regulatory change with a company's indexed policies.

**Layout.** A full report starts with a work-product header that differs by role. The regulation, its effective date and the number of requirements extracted come next. A bottom line follows, stating how many gaps need action, by what date, and the top 3. After that come a summary table, the detailed diffs, any new policies needed and a list of no-gap requirements.

**The summary table.** Every row gives a requirement, the policy affected, the gap and the owner. The gap is rated None (already covered by the policy), Partial (one part addressed, another not) or Full (contradicted or not addressed).

**Blank Owner cells.** An empty Owner cell means that the matched policy has no owner in the plugin's config. The report then asks the user to assign owners with `/regulatory-legal:cold-start-interview --redo` or by editing the policy library in CLAUDE.md, so that `gap-surfacer`, the skill that receives the gaps, can route them. With a populated library and owners set, the report says nothing about config.

**The closing warning.** The template ends by saying that its regulatory citations and policy references were AI-generated and have not been checked against a primary source, and that AI-generated regulatory citations are sometimes fabricated, misquoted or stale. Before acting, readers are told to confirm accuracy, effective date and current status against Westlaw, their firm's research platform or the issuing authority's website. Citations whose tag includes `verify` carry higher fabrication risk and should be checked first.